With the added hosts now moved to the new install, an MCP tunnel in Claude Enterprise may still have its old install connected. If early removal already took it out, there is nothing to do here. Otherwise it goes now, addressed by its own name and directory. Its certificate authority (CA) stays if anything else uses it, and an Owner revokes it if not. This step of a certificate option change removes the first install.